**Rollout checklist: fallback to Opus 4.8 for an existing Claude Fable 5 codebase**

Claude Fable 5's safety classifiers can refuse a request, and fallback retries the refused turn on Opus 4.8. This checklist is for a Python codebase adopting the client-side route in the Anthropic SDK.

1. **Put the middleware on the client.** The beta class `BetaRefusalFallbackMiddleware` takes a list of models, the fallback chain. One installation on the client is enough, and requests carry no per-request `betas`. It is mutually exclusive with the server-side `fallbacks` parameter; an app that must also send such requests uses a separate client instance without the middleware.

```python
from anthropic import Anthropic, BetaRefusalFallbackMiddleware

client = Anthropic(
    middleware=[BetaRefusalFallbackMiddleware([{"model": "claude-opus-4-8"}])],
)
```

2. **List every code path that builds a request.** Tool-use continuations, retry buttons and message regeneration often assemble requests of their own, and any of them can leave out the fallback configuration without warning. Each entry point should set the fallback explicitly.

3. **Include the agents.** Where several agents share a session, the calls of each one, subagents included, need the configuration.

4. **Expect a mixed session.** A refusal moves only the agent that received it to the fallback model. The others remain on Fable 5, so any logic that treats one agent's fallback as session-wide needs correcting.

5. **Use the available help.** For a large repository, Anthropic's migration guide and the `claude-api` skill are the quick way to add fallbacks throughout the code.